**You have the proxy's IP ranges and port: which key takes them?**

With the forward proxy's IP ranges and port in hand, an operator of a Helm-deployed MCP tunnel in Claude Enterprise needs the chart value that aims the Anthropic egress rule at that proxy. If the stack is running, one condition comes first: every pod must already be shown to connect through the forward proxy, because completing the egress policy cuts off the direct route to Anthropic. Once that holds, the ranges and port go into `values.yaml` under `networkPolicy.egress.anthropic`.